# Questions and answers: interpreting Workspace privacy values in Terraform

These answers concern `items.inference_data_privacy` in `anthropic_beta_workspaces`, a data source of the Anthropic Terraform provider (public beta) that lists Workspaces.

**Does `human_review.type` equal to "disabled" prove that human review is off?**
It does not prove it alone. The `human_review` attribute is the Workspace's human review setting, and its `type` is either "disabled" or "enabled". Two conditions must hold together for review to be off: the setting is `disabled`, and Anthropic's approval stands.

**Which attribute shows where safeguards data ends up?**
Look at `safeguards_storage`. It describes where the data that Anthropic's safeguards systems retain for the Workspace goes, using the nested attributes `external`, `internal` and `none`.

**What if it shows `none` while External Storage is still attached?**
The two are compatible. Under `safeguards_storage`, `none` means the organization's zero data retention applies, even if External Storage remains attached.

**Is a newly changed safeguards destination already in force?**
It might not be, because a recent change may not have taken effect yet.

**Why does one `external_storage_id` begin with `estrg_` and another with `arn:`?**
The `external` block of `safeguards_storage` and the `external` block of `transcripts_storage` (the attribute for copies of transcripts and Anthropic's safety findings about them) each contain this read-only string. An External Storage ID starts with `estrg_`. The exception arises through Claude Platform on AWS, where storage with a `provider_config.type` of `aws` uses its bucket ARN as the ID: `arn:<partition>:s3:::<bucket_name>`, with `<partition>` being the partition of the region that holds the bucket.